**Claude Tag setup link events**

Three `ccr_agent_proxy_provisioning_` events in the Activity Feed cover Claude Tag credentials that a person submits for approval through a setup link in claude.ai:

* `ccr_agent_proxy_provisioning_link_submitted`: the credential was submitted.
* `ccr_agent_proxy_provisioning_link_enabled`: it was approved.
* `ccr_agent_proxy_provisioning_credential_rejected`: it was rejected.

The feed records Claude Tag changes while the Compliance API is on for the organization. The related Claude Tag API is in beta for Claude Enterprise organizations only.